The Superintelligence Layer is the component that three Doppel defenses have in common. Doppel is a social engineering defense platform powered by Claude, and its Digital Risk Protection, Email Security, and Human Risk Management all share this one layer. The company's Claude Marketplace listing describes the result as "a threat seen anywhere strengthens defenses everywhere," and says this breaks the social engineering attack chain before phishing becomes a breach.